Interleaved thinking exists to keep a Claude agent from following its starting plan no matter what its tools report. The feature, which is thinking between tool calls, lets a supported model such as Claude Opus 5.6 think again after each result. The agent can then adjust its plan to its findings. This is relevant to any Claude Platform agent whose next step depends on what a tool returns.